Tool runner entry points differ in spelling across the Claude API SDKs, though all sit under the beta namespace. The tool runner is the SDK abstraction that runs the tool-calling loop for the developer, taking a list of tools defined as functions and producing a final message. It is started as follows:

- Python: `client.beta.messages.tool_runner()`
- TypeScript: `client.beta.messages.toolRunner()`
- Java: `client.beta().messages().toolRunner()`
- PHP: `$client->beta->messages->toolRunner()`
- C#: `client.Beta.Messages.ToolRunner()`
- Go: `client.Beta.Messages.NewToolRunner()`